**Q: No Excel open, managed-agent session. Can Statement Auditor still give me a workbook?**

That case is what `xlsx-author` is for. It is one of the components of the Statement Auditor plugin in the Claude marketplace, and it produces a .xlsx file on disk. The listing calls this headless, meaning the file is written directly instead of being built by driving a live Excel workbook. The intended setting, in the listing's words, is "managed-agent sessions with no open Office app." In such a session there is no running workbook to control, so `xlsx-author` delivers the spreadsheet as a saved .xlsx file.